`use-message-templates` belongs to the Conversations & SMS for GoHighLevel plugin from MakeBox and works in four steps. It finds a saved GoHighLevel SMS or email template, fills it with the details of one customer, shows the result, and sends it after approval. Its description also covers requests in which someone asks which SMS templates or snippets they have.